**Wasn't the Claude Code executive assistant at PwC just a personal tool that Ussama Baggili kept for himself?**

No. Ussama Baggili, a partner at PwC, did describe using it himself, passing it questions and getting branded decks back in minutes. But he also told Anthropic that his team began handing it to others at the firm: "We also started providing it to our leaders so they could use it across the organization." The tool in question is what Baggili calls essentially an executive assistant, built in Claude Code by packaging PwC's proposals and offerings with Claude skills and Claude plugins.